**Q: Our travel itinerary tool has a mobile app, a website and a partner API, all calling Claude. Only the website restricts requests. Can we still call the offering non-promptable?**

Possibly not. On Claude Platform, a non-promptable offering depends on limits that your product enforces, and any route to Claude that skips those limits can leave the offering promptable. The standard example is a web app that has a limit while the API behind the same product has none. Your partner API matches that case, and the mobile app deserves the same check. List each way an end customer can reach Claude and confirm the limit applies on each one. If you can't close a gap promptly, treat the offering as promptable in the meantime.